**Q: Checking my understanding: if I ask Claude to onboard my M5Stack board and don't say which model it is, m5-onboard treats it as a Cardputer-Adv?**

Correct. In the m5-onboard skill of the cwc-makers plugin, the `onboard.py` script defaults to `--variant cardputer-adv`, and the skill tells Claude to go with that default when the user says nothing about the model. The skill's stated reason is that the rig it lives on overwhelmingly provisions Cardputer-Adv boards.

If you name another board, such as Core2, CoreS3, Basic or Fire, the default doesn't apply, and the skill tells Claude to pass the matching `--variant` explicitly. Saying just "Cardputer" is a separate case, where Claude is told to ask which of the two Cardputer models you have.